Someone who opens the security comparison page in claude.ai Organization settings will see a heading that differs from the sidebar label they selected, and they are still in the right place. The page, which measures the organization's Claude settings against controls recommended by Anthropic, carries the heading Security Center. The sidebar item leading to it is named Security posture, so both names point to the same page.